**Troubleshooting: the Claude Code Bedrock setup wizard times out waiting for AWS**

*Symptom.* While the Bedrock setup wizard in Claude Code verifies your credentials, the step fails with this text:

```text
Timed out after 60s waiting for AWS. Check your network and proxy settings; if a credential helper needs longer to prompt you, raise CLAUDE_CODE_AWS_CHAIN_RESOLVE_TIMEOUT_MS.
```

*Meaning.* One of the wizard's AWS calls, such as the credential lookup or the identity check, ran past the time limit, and the wizard stopped waiting. The number shown is your own limit. It is 60 seconds unless `CLAUDE_CODE_AWS_CHAIN_RESOLVE_TIMEOUT_MS` sets another value.

*Variants.* A single stalled request can hit its own per-request timeout, and the same step then prints `A request to AWS timed out. Check your network and proxy settings, then try again.` On the model pin step these timeouts print neither message, and the wizard marks a model as `unreachable`.

*Common causes.* A network or proxy may be stalling traffic to AWS, including the SSO token refresh. A credential helper may also be waiting for input that you can't see.

*Recovery.*

1. Run `aws sts get-caller-identity` in the same shell. A hang there places the stall outside Claude Code, in the network, the proxy, or the credential helper in your AWS profile, so repair that first.
2. Finish any interactive sign-in before you open the wizard, for example with `aws sso login --profile myprofile`.
3. Raise `CLAUDE_CODE_AWS_CHAIN_RESOLVE_TIMEOUT_MS`, which takes milliseconds, only when a credential helper in the profile legitimately needs more than 60 seconds to prompt you.